**Who and what may obtain the setup scope**

A workspace member who isn't an administrator can't approve issuer setup for a Claude connector, and the connector's server has to enforce that. The server also turns the request down if it is made for a different client or if its redirect URI matches only in part. Claude's own request uses this value:

```http
redirect_uri=https://claude.ai/api/mcp/auth_callback
```

All three refusals protect the `ema_issuer:manage` scope, used in express admin setup to register a trusted issuer. They are pre-launch test cases for Enterprise Managed Auth (auto-connect), offered on Claude Team and Enterprise plans.